How much damage a leaked API key can do in a Claude Console organization depends partly on one setting. Under the default, whoever finds the key is blocked from sensitive Admin API requests such as inviting people or changing roles. The finder gains those abilities, just as a legitimate script does, when an admin has enabled **Allow API keys to perform sensitive actions** on the Security page.